**Which directory is blocking my Claude Code install?**

After a permission failure on macOS or Linux, you want to know whether Claude Code's installer can write to its download, launcher, version, lock file and cache directories. One shell loop answers that and also creates any that don't exist yet. Run it in Bash or Zsh:

```bash
for dir in ~/.claude/downloads ~/.local/bin ~/.local/share/claude ~/.local/state/claude ~/.cache/claude; do
  mkdir -p "$dir" && test -w "$dir" && echo "writable: $dir" || echo "not writable: $dir"
done
```

The creation comes from `mkdir -p`, and the writability check comes from `test -w`.